Four routes rooted at `/v1/sessions` manage Claude Managed Agents (beta) sessions over raw HTTP, all with the same common headers. `GET /v1/sessions` lists sessions. `GET /v1/sessions/$SESSION_ID` fetches the details of one. `DELETE /v1/sessions/$SESSION_ID` deletes one. `POST /v1/sessions/$SESSION_ID/events` interrupts one when the body holds a `user.interrupt` event.

```bash
HEADERS=(
  -H "Content-Type: application/json"
  -H "x-api-key: $ANTHROPIC_API_KEY"
  -H "anthropic-version: 2026-10-21"
  -H "anthropic-beta: managed-agents-2026-04-01"
)

curl https://api.anthropic.com/v1/sessions "${HEADERS[@]}"
curl https://api.anthropic.com/v1/sessions/$SESSION_ID "${HEADERS[@]}"
curl -X DELETE https://api.anthropic.com/v1/sessions/$SESSION_ID "${HEADERS[@]}"
curl -X POST https://api.anthropic.com/v1/sessions/$SESSION_ID/events "${HEADERS[@]}" \
  -d '{"events": [{"type": "user.interrupt"}]}'
```